Crash and hang reports for the signed-in Windows user are kept apart from the machine-wide ones, so someone investigating an Office failure with Claude for M365 has a second folder to check besides `%ProgramData%\Microsoft\Windows\WER`. Windows Error Reporting usually writes these per-user reports to the path below. The authority for that location is a Microsoft Learn blog post that has been archived.

```text
%localAppData%\Microsoft\Windows\WER
```